**Narrowing memories to part of a store**

To limit results to memories under one part of a memory store, supply a prefix ending in `/`. Matching works on whole path segments, which is why `/notes-archive/todo.md` is excluded by `/notes/` while `/notes/todo.md` is included. With no prefix, the entire store is listed. Keep secrets and personally identifiable information out of the value, because it shows up in request URLs. The Anthropic Terraform provider calls this field `path_prefix`, inside `find_one_by` on the `anthropic_beta_memory` data source.

```hcl
data "anthropic_beta_memory" "example" {
  memory_store_id = "memstore_..."
  find_one_by = {
    path_prefix = "/notes/"
  }
}
```